Eligibility to apply to Anthropic for zero data retention (ZDR) as an end customer, meaning a customer of a Claude Platform vendor, rests on three conditions that must all hold. The applicant is an established company that Anthropic can verify from public records, it has a direct agreement with the vendor, and it uses the vendor's product for its own internal business use. Vendors should refer, and send enrollment links to, only those end customers who need ZDR and are likely to qualify.